**Pinned to a dated model ID**

*Production is pinned to `claude-opus-4-5-20251101`, with `claude-fable-5-2` under evaluation. I'd assumed the memory tool was experimental and limited to the newest releases. Can both use it?*

Both can. The memory tool, which lets Claude store and retrieve files across conversations, is a stable, Anthropic-provided tool that works with all Claude 4 and later models. Besides your two, the supported models include `claude-opus-5-6`, `claude-sonnet-5-6`, `claude-haiku-5-5`, `claude-mythos-5-2`, and `claude-haiku-4-5-20251001`.

Because Anthropic provides the tool, you write no input schema for it, and the tool itself needs no beta header. This `tools` entry is the whole configuration:

```json
{"type": "memory_20250818", "name": "memory"}
```

You still implement the client-side handler that runs the memory commands.